**Does Anthropic call my custom tool functions for me in Managed Agents, or can I still wrap them in my own checks?**

You run them yourself, so the checks stay under your control. In Claude Managed Agents (beta), each custom tool call reaches your client as an `agent.custom_tool_use` event, and your client sees it before responding. The tool handler goes in your event loop, along with any logic that lived in Claude Agent SDK `PreToolUse` or `PostToolUse` hooks. In Python, with your own `get_weather` function and an open event stream:

```python
for event in stream:
    if event.type == "agent.custom_tool_use":
        # former PreToolUse logic
        result = get_weather(**event.input)
        # former PostToolUse logic
        client.beta.sessions.events.send(
            session.id,
            events=[
                {
                    "type": "user.custom_tool_result",
                    "custom_tool_use_id": event.id,
                    "content": [{"type": "text", "text": result}],
                }
            ],
        )
```

Built-in tools work differently: reviewing every one of their calls takes `permission_policy: always_ask`.